**Surely the GitHub repo is configured on the agent, alongside its tools? I can't find the argument in `agents.create` for Claude Managed Agents.**

Look at the session instead. A repository is mounted through the `resources` list of `client.beta.sessions.create` in the Python SDK, using an entry of type `github_repository`:

```python
import os

session = client.beta.sessions.create(
    agent={"type": "agent", "id": agent.id, "version": agent.version},
    environment_id=environment.id,
    async_tools={"type": "enabled"},
    resources=[
        {
            "type": "github_repository",
            "url": "https://github.com/owner/repo",
            "mount_path": "/workspace/repo",
            "authorization_token": os.environ["GITHUB_TOKEN"],
            "checkout": {"type": "branch", "name": "main"},
        }
    ],
)
```

The `url` identifies the repository, `mount_path` sets where it is mounted, and `checkout` selects the `main` branch. The `authorization_token` value is read from the `GITHUB_TOKEN` environment variable. `agent` and `environment` stand for the agent and environment you created earlier.